**Routing Mantle traffic through a gateway that supplies credentials**

Some organizations send model traffic through a centralized LLM gateway that injects AWS credentials on the server side. For Claude Code using Amazon Bedrock's Mantle endpoint in that setup, requests should leave the client with no SigV4 signature and no `x-api-key` header. The variable that turns off client-side authentication is `CLAUDE_CODE_SKIP_MANTLE_AUTH`. It is combined with `CLAUDE_CODE_USE_MANTLE` and a base URL pointing at the gateway, shown here in PowerShell:

```powershell
$env:CLAUDE_CODE_USE_MANTLE = "1"
$env:CLAUDE_CODE_SKIP_MANTLE_AUTH = "1"
$env:ANTHROPIC_BEDROCK_MANTLE_BASE_URL = "https://your-gateway.example.com"
```